**How long do Managed Agents session transcripts stick around?**

*Coming from request-and-response APIs, I expected everything to vanish once my agent finished its work. Does the transcript clean itself up?*

It stays until you remove it. In Claude Managed Agents (beta), a session is a long-running interaction and a stateful resource, and its transcript persists until you, the developer, delete it. An agent finishing its task or waiting for input doesn't change that rule. If you want a transcript gone, deleting it is your job. Related to this, Managed Agents is not eligible for zero data retention (ZDR), with an exception for self-hosted Managed Agents under Legacy ZDR.